**Q: For spotting urgent mail in the Email Agent Demo, surely a quick check for the word "urgent" in the subject is the recommended default, with AI as a fallback?**

No. The listener-creator skill in Anthropic's Email Agent Demo tells Claude to default to `context.callAgent()`, the listener's AI analysis method, for decisions such as urgency. Hard-coded keyword lists are what it says to avoid, and it gives this line as the example:

```typescript
// const isUrgent = subject.includes("urgent") || subject.includes("asap");
```

According to the skill, AI classification provides better accuracy and adaptability, while keyword lists are brittle and prone to false positives. Simple string checks still appear in its template, but as a basic sender filter that runs before the AI call.